`inventory/` and `safeguards-data/inventory/` hold the S3 inventory reports of an Enterprise Frontier Safeguards (EFS) customer-held Amazon S3 bucket, and Anthropic's CloudFormation template divides access to them. The `s3.amazonaws.com` service writes the reports, provided that the source account is the bucket's own account, the source ARN is the bucket, and the ACL is `bucket-owner-full-control`. The maintenance role may read the reports. The verify role may read just the `manifest.json` and `manifest.checksum` files in those folders.